Each before/after transcript pair in a `/claude-api hillclimb` report places a single prompt's run under the baseline version of a Claude-powered app next to its run under the winning version. The report contains two or three pairs. They are chosen from eval cases that illustrate the behavior the changes were targeting, so the user can see the quality change directly instead of taking the score on faith.